To let people use their Claude accounts in a third-party app, an Admin of a Claude Console organization begins by creating an OAuth app in the Console, which isn't possible for organizations managed through a cloud provider. A setting labeled What the app can do holds the option to pick, "Sign in with Claude for individuals." Accepting the terms when prompted completes these opening steps of the Sign in with Claude beta.